A university's course-catalog chatbot reaches Claude through a campus gateway that admits callers by token, while the Claude API behind it needs an API key. The C# web app and the Go indexer each set both as client credentials, and both broke on upgrade.

SDK clients for Claude API version `2026-10-21` hold one credential. Keep the gateway token as that credential and add the key as an ordinary `X-Api-Key` header. In the C# SDK v13, keep `AuthToken` and set `X-Api-Key` with `ExtraHeaders`. In the Go SDK v2, keep `option.WithAuthToken` and add `option.WithHeader`:

```go
client := anthropic.NewClient(
	option.WithAuthToken(gatewayToken),
	option.WithHeader("X-Api-Key", apiKey),
)
```

The gateway needs a change too. Have it remove its `Authorization` header before it forwards the request, because the Claude API expects one credential for each request.